**Host and URL for Delete a Memory Store on Amazon Bedrock**

`https://bedrock.$AWS_REGION.amazonaws.com` is the regional host used in the example request for Delete a Memory Store, a beta endpoint of the Claude API on Amazon Bedrock. The shell variable `$AWS_REGION` supplies the AWS region. Adding the endpoint's path, with `$MEMORY_STORE_ID` standing for the store's ID, gives the full URL:

```
https://bedrock.$AWS_REGION.amazonaws.com/anthropic/v1/memory_stores/$MEMORY_STORE_ID
```

A DELETE request to this address removes the store, and the removal can't be undone.